With one afternoon left before a team demo, Declan, a data consultant, has to choose which edits to make to a skill that lost a comparison. He wants to know what to change, how urgent each change is, and what it should achieve.

The post-hoc analyzer in the skill-creator plugin (anthropics/claude-plugins-official) puts this in the `improvement_suggestions` array of `analysis.json`. Every object in the array has `priority`, `category`, `suggestion` and `expected_impact`. The schema gives one sample:

```json
"improvement_suggestions": [
  {
    "priority": "high",
    "category": "instructions",
    "suggestion": "Replace 'process the document appropriately' with explicit steps",
    "expected_impact": "Would eliminate ambiguity that caused inconsistent behavior"
  }
]
```

That sample replaces a vague instruction with explicit steps in order to remove ambiguity. Declan can begin with entries whose `priority` is "high", use `category` to see what kind of change is proposed, and read `expected_impact` for the intended effect.